**`./agents/setup.sh` in the road trip planner quickstart**

`./agents/setup.sh` is the provisioning script of Anthropic's road trip planner quickstart, a Next.js chat built on a Claude Managed Agents session. You run it after installing the project's dependencies. The script calls `ant apply` with the `--yes` flag to create the app's Managed Agents resources, and it depends on two tools: version 2.0 or later of the `ant` CLI, and `jq`.

```bash
npm install
./agents/setup.sh
```